**Comparing five connector categories in the Bio-Research plugin**

Anthropic's Bio-Research plugin, part of the anthropics/knowledge-work-plugins GitHub repository, groups its MCP servers (its connections to data sources and tools) into categories. For each category, its CONNECTORS.md gives a placeholder that plugin files use to refer to the connected tool, the servers included with the plugin, and other options. Five of the categories compare as follows.

| Category | Placeholder | Included | Other options |
|---|---|---|---|
| Literature | `~~literature` | PubMed, bioRxiv, Consensus | Google Scholar, Semantic Scholar |
| Journal access | `~~journal access` | Wiley Scholar Gateway | Elsevier, Springer Nature |
| Data repository | `~~data repository` | Synapse | Zenodo, Dryad, Figshare |
| Scientific illustration | `~~scientific illustration` | BioRender | None listed |
| AI research | `~~AI research` | Owkin | None listed |

Literature has the most included servers, with three: PubMed, bioRxiv and Consensus. The other four categories in the table include one server each.

Literature and journal access are separate categories with separate placeholders. Google Scholar and Semantic Scholar are the alternatives under literature, while Elsevier and Springer Nature are the alternatives to Wiley Scholar Gateway under journal access.

Data repository has the longest list of alternatives. Synapse is the included server, and Zenodo, Dryad and Figshare are the three other options.

At the opposite end, scientific illustration and AI research name a single server and nothing further. BioRender fills `~~scientific illustration`, and Owkin fills `~~AI research`.